Over one afternoon, a brewer talks through a dozen recipe adjustments with a fermentation assistant built on the Claude Messages API. The developer counts the words on screen, compares them with the input size of the latest request, and finds the request larger than the visible chat explains.

Part of that input is Claude's earlier reasoning. Thinking is the work Claude does before answering, and it is returned in thinking blocks that the app sends back on later turns so Claude keeps its reasoning. Those earlier blocks stay in the conversation and count as input, so they take up context even when they show no text.

The feature that frees this space is thinking block clearing. It suits the brewer's long sessions better than hand-editing, because thinking blocks that an app sends are meant to go back unchanged.